No more than once in any 30-day period is a frequency limit that businesses follow when they offer Enterprise Frontier Safeguards (EFS) to their own customers, known as end customers. It exists for cases where a change is needed, since the expectation is no change at all. A second change ten days after the first would break the limit. The thing it governs is an end customer's user profile.